A long list of lab values arrived in Devon's Function account, and after a twelve-hour shift driving a delivery route he has no patience for reading it line by line. He wants the overall picture, a sense of what deserves a closer look, and some idea of what to eat.

Claude's Function Health connector, which links a Function member's account to Claude, covers all three wishes. It gives an at-a-glance summary of lab results by category, helps the member understand which health areas may need more attention, and provides nutrition plans informed by those lab results.

Devon is a Claude Pro user in the United States, so he qualifies; Max and Ultra users there do too. Once he has connected Function Health in Settings > Connectors, he asks in plain language. Medical decisions still go to his physician.